Where are the scripts that build an eval report for the claude-api skill? Their location is written as `<base directory>/shared/evals/report`, and the leading placeholder has to be filled in before Node can run `build-report.mjs` or `build-report-lite.mjs` from there. Guessing the path is unnecessary, because the skill shows it at load time. Look for the value labelled "Base directory for this skill" and use it in place of `<base directory>`.